**My understanding is that when the OpenAlex plugin finds papers for Claude, it also shows the search it ran. Is that correct?**

Yes. In the OpenAlex plugin for Claude, the literature-search skill finds scholarly papers on a topic with OpenAlex and reports them along with the exact query behind them. OpenAlex is the index being searched, described in the Claude marketplace listing as the free and open index of the world's scholarly research. The skill is meant for requests such as asking for papers, studies, evidence or prior work on a topic, or asking for a reading list. A request for prior work on a subject would therefore come back with both the papers and the query that produced them.